**What Claude Desktop on 3P calls its choice of proxy**

To pick a proxy for its own traffic, Claude Desktop on 3P first uses whatever an administrator fixed in managed configuration, and uses the OS proxy settings only when nothing is fixed there. Any proxy auto-configuration (PAC) rules are evaluated request by request. The result of this choice is called the app proxy. The administrator's fixed setting, either `egressProxyUrl` or `egressProxyPacUrl`, is called the pinned key, and releases before 1.44121.1 ignore it.